# Troubleshooting: Claude Desktop still uploads programs to home directories on SSH hosts

**Symptom.** You preinstalled the remote server and Claude Code on your Linux SSH hosts and set `sshHostProgramsPreinstalled`, yet a device keeps placing both programs in the SSH user's home directory.

**First check.** Ask the user to quit and reopen Claude Desktop and connect to a host. Open `ssh.log` in that device's logs directory and search for `two programs preinstalled on SSH hosts`. The line appears when the key is on. Finding it on the pilot device proves nothing about the others, so inspect each one.

**If the line is missing, work through these causes:**

* **The key came by the wrong route.** Only device management delivers it. Claude Desktop disregards it in the local configuration, in the response of a bootstrap server, and in the Enterprise Admin Console.
* **The policy is unreadable.** A device whose policy Claude Desktop can't read may behave as though the key were absent and upload both programs.
* **The Windows value is wrong.** It must be a `REG_DWORD` of `1` in machine policy (`HKLM`). Move keys out of user policy (`HKCU`) before writing it, because any value in machine policy makes Claude Desktop ignore user policy completely.
* **The Linux file is an export.** If `/etc/claude-desktop/managed-settings.json` contains `$schemaVersion`, it was exported from the in-app configuration window. The key then belongs at `codeSurface.sshHostProgramsPreinstalled`, within the existing object if one is present. The same applies to `autoUpdate.disabled` (for `disableAutoUpdates`) and `workspace.claudeCodeProcessWrapperEnabled` (for hosts with a launcher). A top-level key causes every nested setting, the connection among them, to be ignored.
* **Someone turned the key off.** With the value `false` and the app reopened, home directory uploads are the expected behavior, and hosts that can't run programs from home directories become unusable. If that reversal was intended, release any update hold kept only for this key.